A veteran iPhone specialist watches colleagues from other areas start changing the app with coding agents. He worries about sluggish screens and memory trouble, and about what his role becomes.

DoorDash co-founder Andy Fang addressed this in an "Office Hours with Boris Cherny" conversation. He said domain experts, in iOS for example, are still needed for particular parts of the architecture, for how memory is managed, and for latency and performance. A whole team of iOS experts is unnecessary, however, and there can be far fewer of them.

Fang described the remaining experts as gatekeepers. They can build agents that check for the things they care about, or write their architectural principles in MD (markdown) files. That arrangement lets many more people work as generalists who move fluidly across the codebase.